The message `cannot create or write to base directory` means a Claude Code self-hosted runner could not set up the folder holding its repository checkouts and per-session working directories. It creates that folder at startup and must be able to write there or to the parent. Versions before v2.1.225 waited for the first session, so sessions failed instead. The folder is `/workspace` unless changed with `--base-dir <path>` or `SELF_HOSTED_RUNNER_BASE_DIR`, and it should match across an environment's runners. On Windows, which is unsupported, no default exists, so leaving both unset stops the runner at startup. This is part of a Team and Enterprise public beta.

```bash
SELF_HOSTED_RUNNER_BASE_DIR=/workspace
```